Suppose users of Claude Desktop on 3P with Amazon Bedrock need a model for which the provider still doesn't review Claude's actions when Claude Code's built-in safety check ends on February 16, 2027. The administrator should then take Auto mode out of the Claude tab and the Code tab. It disappears after each user quits the app and opens it again. The switch to turn off is **Allow Auto mode**, configuration key `autoModeEnabled`.